**Removing versus archiving a Managed Agents vault**

A developer who is finished with a vault, the Anthropic-managed credential store in the Claude Managed Agents beta, has two distinct calls available. Sending `DELETE` to `/v1/vaults/{vault_id}` deletes it, and this call is named DeleteVault. Sending `POST` to `/v1/vaults/{vault_id}/archive` archives it, under the name ArchiveVault. In the Go SDK the corresponding methods are `client.Beta.Vaults.Delete` and `client.Beta.Vaults.Archive`.